**Developer API keys and Safety Cases API message reads**

A Developer API key doesn't work for message reads (requests to read a flagged message) on Claude Platform: every such Safety Cases API read returns a 404 error. Send an access token for flagged messages in its place. If `ANTHROPIC_API_KEY` and `ANTHROPIC_AUTH_TOKEN` hold other credentials, unset them:

```bash
unset ANTHROPIC_API_KEY ANTHROPIC_AUTH_TOKEN
```